**Slowing down before the Compliance API returns 429**

To throttle proactively, a Claude Compliance API client reads the budget from responses to its authenticated requests. What is left in the window appears in `anthropic-ratelimit-requests-remaining`, the per-minute total in `anthropic-ratelimit-requests-limit`, and the RFC 3339 reset time in `anthropic-ratelimit-requests-reset`. An exhausted window looks like this:

```http
anthropic-ratelimit-requests-limit: 600
anthropic-ratelimit-requests-remaining: 0
anthropic-ratelimit-requests-reset: 2026-04-21T14:38:25Z
```

These values normally describe the shared budget. Two cases may show a limit of their own: Security posture and the remote session list ordered with `order_by=updated_at`.